**Troubleshooting: marketplace plugins stay uninstalled or out of date in Claude Desktop on 3P**

*Symptom.* A plugin marketplace (a `marketplace.json` catalog that lists Claude plugins) loads in Claude Desktop on 3P, but its plugins don't install or update automatically.

*First check: the pin.* A pin ties a marketplace entry to fixed content, for example a commit in `ref`. If the entry needs a pin, confirm that the pin is valid. Three mistakes can make an entry behave as `"available"`:

- a commit SHA written in shortened form
- `manifestSha256` set on a git source
- `ref` set on a `url` source

*Second check: the log.* For a git marketplace with no pin, open `main.log` and search for the messages below. Any one of them means that Claude Desktop installs and updates nothing automatically from that marketplace.

| Message | Meaning |
|---|---|
| "anyone can read its repository" | The entry has a credential, yet the repository is public. |
| "couldn't check its repository" | The host gave no clear answer on whether the repository is private. |
| "its address leads to a public host" | The entry has no credential, and its server redirects git to a public host. |

A server that gives no answer has the same effect on an unpinned entry that has no credential: nothing installs or updates automatically.

*Impact on users.* With either of the two messages about the repository ("anyone can read its repository" and "couldn't check its repository"), the plugins that users already have stay in place. Users can also still install and update plugins themselves.